**We put a streaming proxy in front of Claude years into this project, and it only passes along the text. Now I'm writing an eval and can't see token usage or why a response stopped. Do I have to rewrite the proxy?**

A rewrite isn't needed. Make a small additive change to the proxy's final event so that it also carries `model`, `usage` and `stop_reason`. Additive means you add those fields and leave the rest of the event in place. The eval runner can then record all three for each case while still going through the app's real entry point. They matter because the eval report needs them to derive cost and to flag truncated responses. The same fix applies to any wrapper that hides these fields.